# Questions from administrators about limits in Claude Code 2.1.341

The answers describe Claude Code 2.1.341, released December 9, 2026.

**If I turn auto mode off for the organization, do open sessions keep it?**
Not for long. The release improved managed settings so that the policy also reached running sessions, taking effect soon after they next entered auto mode.

**Where auto mode stays on, may Claude stop any program?**
Auto mode was changed to instruct Claude to stop only programs that it had started itself. A user can still ask it to stop a different one.

**Why do some claude.ai connector tools prompt every time?**
For connectors that an organization limits, 2.1.341 made tools without their own setting ask before each use.

**Can Claude see a repository from Slack without write access?**
Yes. Claude Tag, which is Claude in Slack, gained a read-only level for github.com repositories in admin settings. It allows reading and rules out pushing and commenting.

**Are saved SSH and cloud logins hidden from sandboxed commands in Claude Desktop?**
In this version the hiding was paused in Desktop. It still applied with telemetry off, and on third-party providers where Claude Code's own settings turn on the sandbox. Admins who wanted to keep access were told to set `sandbox.credentials.preset` to `"none"` in managed settings.

**Is there a catch with that setting?**
Yes. Unless `parentSettingsBehavior: "merge"` is set, any setting in managed settings turns the sandbox off.